**Q: We're shipping a product for kids that schools may also use. Which laws will the product-legal launch review raise?**

The launch-review skill in Anthropic's claude-for-legal repository has two sector overlays, or lists of regimes to surface, that fit. The children/minors overlay lists COPPA (US operators of services directed to children under 13 or with actual knowledge), CA AADC and state age-appropriate design codes, platform age ratings (ESRB, PEGI), addictive-design scrutiny (NY Safe for Kids Act, CA SB 976 and analogs) and FTC endorsement guides for kid-directed influencers. The education overlay lists FERPA (if a school or a school-acting service provider), state student-privacy laws (NY Ed Law 2-d, IL SOPPA, CA SOPIPA + AB 1584) and COPPA if K-12 data under 13 is involved.